"Another organization's External Storage" begins the message of one **Test setup** check for Enterprise Frontier Safeguards (beta) customer-owned storage on Amazon S3. An External Storage is Anthropic's record of a bucket. The check fails when another Anthropic organization has used part of this setup, or when the bucket name is in use in a different AWS account. Storage destinations of a deleted organization can also be counted.